The `/matter-intake` skill in Anthropic's litigation-legal plugin (claude-for-legal repository) does not issue a legal hold. During intake it asks whether a hold has been issued and flags the hold if it is missing, while the user is the one who issues it. Where no hold exists and litigation is active or reasonably anticipated, the skill flags this urgently and offers to run `/litigation-legal:legal-hold [slug] --issue` after intake completes, where `[slug]` is the matter's short name.